Yuki no longer wants to support an old linting plugin in the Claude Code marketplace she runs for a university lab. Her stopgap was telling colleagues by word of mouth to avoid it, and she would rather mark it as on its way out.

Claude Code marketplaces have no deprecation state for a plugin, so no flag in `marketplace.json` (the marketplace's catalog file) keeps it listed with a deprecated status. The nearest option is to retire it outright:

1. Remove the plugin's entry from `marketplace.json`.
2. Map the plugin's name to `null` in `renames`.
3. Optionally, set `forceRemoveDeletedPlugins`.

The first two steps make up the procedure, and the third is Yuki's choice. This route takes the plugin out of the catalog instead of labeling it as deprecated.